**Q: If a worker in `/math-proof:siege` gets cut off halfway, I assume its work is just thrown away?**

A: It is kept and read. In the math-proof plugin's siege skill, a query whose status is "partial" has a file `DIR/round{r-1}_q{k}.partial.md` in the run directory, holding the notes of an engine that was cut off part-way. The plan brief, which instructs the judge planning round r, says to read that file for leads and for material to build new queries on. Nothing in it counts as established, however. It can prompt a new query or an OPEN line in the claims ledger, but never by itself a PROVED line. The one exception is a partial file that holds a complete written proof or refutation of the goal.